**What's the endpoint path for counting tokens with Claude?**

*I'm listing the Claude API paths our service calls, with data handling status for each. What's the path for pre-request token counts?*

Add `/v1/messages/count_tokens`. This is the token counting endpoint, used to count tokens before sending requests. It takes the same structured inputs as message creation, with a few exceptions such as the MCP connector and `url` or `file` image and document sources, and returns `input_tokens`. In the Python SDK the method is `client.messages.count_tokens`.

For your status column, `/v1/messages/count_tokens` is the endpoint to which token counting's data handling eligibility applies. It is eligible for zero data retention, with restrictions applying to Covered Models, and it is eligible for HIPAA readiness.